**The `prepaid_extra_usage_auto_reload_*` activity types**

`prepaid_extra_usage_auto_reload_enabled`, `prepaid_extra_usage_auto_reload_disabled` and `prepaid_extra_usage_auto_reload_settings_updated` are activity types in the Claude Compliance API feed at `GET /v1/compliance/activities`. In that order, they record that prepaid usage credit auto-reload was enabled, was disabled, or had its settings updated. Their schemas list only the common activity fields: `type`, `actor`, `id`, `created_at`, `organization_id` and `organization_uuid`. None of the three has an amount field.